A paralegal studying for the bar after work is enrolled in a commercial prep course. Worried about falling short, he would like to follow its calendar and also keep a second complete schedule of his own.

The study-plan skill in the Law Student plugin of Anthropic's claude-for-legal repository is written to prevent that. For a student on a commercial course, it tells Claude to ask one question, wait for the answer, and have the student pick a single role for the plan: supplement, which layers extra practice on top of the course, or replace, which drops the course calendar. Picking both is ruled out. The skill's reason is burnout: running two full curricula against each other is "how students blow up in week 4." His answer is recorded in the YAML plan as:

```yaml
prep_course_mode: supplement | replace
```

One of the two values is kept.